**Q: I assumed `mcpdo tools/call --task` would return right away so I could check on the job later. Why is my shell just sitting there?**

That wait is expected. With `mcpdo`, the MCP Inspector's experimental connection client, a task-augmented call on a legacy connection still blocks until the task finishes, and then it prints the final result:

```bash
mcpdo @my-server tools/call --task start_job size:=large
```

A task may reach `input_required`, meaning the server needs an answer. `mcpdo` handles that question like any other elicitation (a question a server asks mid-call). On an interactive TTY it prompts inline. With `--format json` or no TTY, the command returns `elicitationPending` with an `elicitationId`, and you answer with `mcpdo elicitation/respond <elicitationId>`.